Two engineers on a restaurant-reservation bot are arguing over a cleanup job. One wants departed venues wiped with no trace in the admin tools. The other sometimes looks back to see which booking servers a venue had connected.

The bot uses Claude Managed Agents, and each venue's logins are credentials in a vault, a per-user credential collection available in beta with the `managed-agents-2026-04-01` header. The two removal options differ in what they leave behind. Deleting a vault or a credential is a hard delete, and the record is not retained. Archiving purges the secrets but keeps an audit trail.

For venues whose history might matter, the job should call `POST /v1/vaults/{id}/archive`, or `POST /v1/vaults/{id}/credentials/{cred_id}/archive` for one credential. Delete suits throwaway test venues whose records nobody will look up.